**Primary objective (NIH/FDA clinical protocol template)**

The primary objective, as defined in the NIH/FDA clinical protocol template included with the clinical-trial-protocol skill in Anthropic's anthropics/healthcare repository, is the main question of the trial. The template says this objective generally drives statistical planning for the trial. Its example of such planning is the calculation of the sample size needed to provide the appropriate power for statistical testing.